A build-tools developer, Amara, needs her client to reload its settings whenever someone edits the project's config file on the server. She has already asked to be told about that file and now has to write the parser for whatever comes back.

In the Model Context Protocol (MCP), version 2026-07-28, a client that lists a URI in `resourceSubscriptions` of its `subscriptions/listen` request receives `notifications/resources/updated` on the open stream:

```json
{
  "jsonrpc": "2.0",
  "method": "notifications/resources/updated",
  "params": {
    "_meta": {
      "io.modelcontextprotocol/subscriptionId": 1
    },
    "uri": "file:///project/config.json"
  }
}
```

Amara reads two values from `params`. The `uri` names the resource that was updated. The `io.modelcontextprotocol/subscriptionId` in `_meta` identifies the subscription, and here it is `1` because her `subscriptions/listen` request used `"id": 1`.